**Decision guide: does the Floot plugin fit your app?**

Floot is a plugin in the Claude marketplace that lets Claude build and launch apps. Four questions help match it to a project. The answers about what Floot offers are the claims of its marketplace listing.

**Where do you work with Claude?**
Floot works in Claude, in Claude Code and in Cowork. If you use any of those three, the plugin runs where you already are.

**Do you have a Claude subscription?**
The building is done by Claude on your existing Claude subscription. For that reason, the listing says, you don't buy any AI credits from Floot.

**What does the app need behind its screens?**
Compare your requirements with what Floot says each project includes: a database, user sign-in, file storage, email and push notifications. An app that keeps records, lets people sign in and sends them notifications has needs that all appear on that list. Floot states that you don't need to set up any servers.

**Where should people find the app?**
A Floot app goes online as a web app at its own address. If your users are on phones, the listing says the app can also be shipped for iOS and Android, through the App Store and Google Play.

A person who works in Cowork, holds a Claude subscription and wants an Android app with sign-in would find each of those points covered by Floot's description.